Among its instructions to Claude, the `/pre-meeting` skill in Anthropic's Claude for Financial Advisors plugin has a rule about ordering: "Underperformance goes first, not buried". The skill builds a prep document for a client review meeting, and that document includes a portfolio review and talking points. When the portfolio data shows underperformance, Claude is to lead with it and not tuck it further down.